On a Monday morning, Henrik, the on-call engineer at a weather-data startup, finds that Anthropic's API has switched off the endpoint receiving their traces. He has fixed the collector and wants Terraform to turn deliveries back on.

Terraform won't do that. In the Anthropic Terraform provider, a telemetry destination (an endpoint that receives exported traces) has a `state` that says whether it receives deliveries, visible through the `anthropic_telemetry_destinations` data source. Terraform does not change `state`. To enable a destination again after the API disables it, Henrik uses the Console or the API.

A teammate suggests `terraform apply -replace`. That command also gives an enabled destination, but it carries a risk: it deletes the old destination first, so export stops if the API refuses the new one. Henrik re-enables the existing destination in the Console, which avoids that deletion.